A failed Claude API call from a .NET application can fail on either side of the connection, and the Anthropic C# SDK uses a different exception for each case. When the API answers with an error response, the exception is `AnthropicApiException`. When no connection to the API can be made, the exception is `AnthropicIOException`. The common parent of these two types, and of the SDK's remaining exceptions, is `AnthropicException`.